**Two symptoms of a lock deployed without its list**

A missing allowlist causes opposite problems for two Claude Code locks. If nothing in the sandbox can reach the network, the managed domain list may be empty while the network lock is on, a combination that blocks every sandboxed outbound request. If MCP servers aren't being blocked, it may be that neither a managed source nor the settings passed by the launching app (parent settings) contain an `allowedMcpServers` list. Administrators avoid both by setting `allowedDomains` next to `allowManagedDomainsOnly` and `allowedMcpServers` next to `allowManagedMcpServersOnly`.